**I'm new to debugging Claude Code. My status line script misbehaves, and the debug log doesn't show its full output. Is there a more detailed mode?**

There is. The environment variable `CLAUDE_CODE_DEBUG_LOG_LEVEL` sets the minimum log level that Claude Code writes to the debug log file. It accepts `verbose`, `debug`, `info`, `warn`, and `error`, and the default is `debug`. High-volume diagnostics, including full status line command output, are written at `verbose`, so that is the value you need:

```bash
export CLAUDE_CODE_DEBUG_LOG_LEVEL="verbose"
claude --debug
```

When you have the opposite problem and the log is too noisy, raise the level to `error`.